A podcast studio runs its show-notes writer on Claude Managed Agents. The developer wants lighter reasoning for short episodes and hunts through the agent definition for a switch. She also wires a dashboard box to display the reasoning, and the box stays blank.

Neither result is a bug. In Managed Agents, thinking (the reasoning Claude does before answering) is always on, and an agent has no `thinking` field like the one in the Messages API. The way to tune it is effort, the setting for how readily and how deeply Claude thinks. It is set on the agent's model, and she lowers it there.

A session reports thinking through `agent.thinking`, one of its session events. That event has no text, which explains the empty box. The dashboard can use it to indicate that thinking occurred, but it has no words to print.